**Q: I've avoided using Claude for slides because I assume it'll throw out our company template. Would it?**

Claude for PowerPoint keeps your existing template and brand styling intact. It is a sidebar in Microsoft PowerPoint where you draft, edit and restructure presentations through conversation. Hand it an outline, a document or notes and it produces a first-draft deck. On existing slides it shortens bullets, adjusts tone for an audience and adds speaker notes. It also helps reorder sections, split dense slides and merge overlapping ones, and it applies consistent titles, bullet styles and layouts across the deck. If you are unsure how to present a point, ask which layout or chart type fits best.